# Design note: when the Claude Code auto mode classifier model can't be used

Claude Code auto mode relies on a classifier model to review actions. What happens when that model can't be used depends on how it was selected and on why it is out of reach.

**A default selection falls back.** The default classifier is Claude Sonnet 5, or in some sessions the model in `ANTHROPIC_DEFAULT_SONNET_MODEL`. If that model is unavailable from your provider, or a model policy excludes it, Claude Code switches to a fallback model. The fallback is the model your session runs on, except in a Fable session, where it is an Opus model.

**An explicit selection has two outcomes.** From Claude Code v2.1.302, `CLAUDE_CODE_AUTO_MODE_MODEL` lets you name the classifier model.

* When a model policy excludes the model you named, the default classifier model checks your actions. To get your own choice back, set a model that the policy allows.
* When your provider can't serve the model you named, nothing checks your actions. The checks fail, and Claude Code denies each action it checks. Set a model that the provider serves, or remove the variable.

A provider gap therefore leads to a fallback for the default model and to denials for an explicitly named one.

**Substitutions show up in the debug log.** Start a session with `claude --permission-mode auto --debug-file classifier-debug.log` and have Claude run a command for review, such as `curl https://example.com`. If the `classifier_request_started` line shows a model other than yours after `model=`, search for `ignoring CLAUDE_CODE_AUTO_MODE_MODEL` to read the reason and any step to take.